`Map` fields cause a validation error in Java classes used for structured outputs with the Claude Java SDK. When the SDK derives a JSON schema from the class, a field of `Map` type produces an empty `"properties"` field. Each class in the schema has to define at least one property, so the empty result is rejected.

```java
static class Glossary {
    public Map<String, String> terms; // produces an empty "properties" field
}
```